**Decision guide: synchronous or asynchronous calls in the Anthropic Java SDK**

The Anthropic Java SDK offers three ways to call the Claude API. The examples share one request for Claude Opus 5.6:

```java
MessageCreateParams params = MessageCreateParams.builder()
    .maxTokens(1024L)
    .addUserMessage("Hello, Claude")
    .model(Model.CLAUDE_OPUS_5_6)
    .build();
```

**Your code wants the result directly.** Use the default client, `AnthropicClient`, which is synchronous. `client.messages().create(params)` returns a `Message`.

**Most calls are synchronous, but some should not be.** Keep the default client and switch modes at the call site with `async()`:

```java
AnthropicClient client = AnthropicOkHttpClient.fromEnv();
CompletableFuture<Message> message = client.async().messages().create(params);
```

This route also avoids a second client. An application should create no more than one, because the connection pool and thread pools inside a client are more efficient when all requests share them.

**The application is asynchronous throughout.** Start with the asynchronous client:

```java
import com.anthropic.client.AnthropicClientAsync;
import com.anthropic.client.okhttp.AnthropicOkHttpClientAsync;

AnthropicClientAsync client = AnthropicOkHttpClientAsync.fromEnv();
CompletableFuture<Message> message = client.messages().create(params);
```

No `async()` step appears here, since the client is already asynchronous. It accepts the same options as its synchronous counterpart, and the difference is that most of its methods return a `CompletableFuture`.

**You need to abandon requests midway.** An async call gives you a future that you can cancel. On Java 9 or later, cancellation reaches past the future: the HTTP request is aborted and no more retries are made. The SDK also runs on Java 8, but this behavior is specified for Java 9 and up, so check your runtime version before relying on it.